An IT director at a manufacturer hears three requests in one week. The tooling team wants its own plugins to stay current, the factory-software group wants nothing to change by surprise, and a few volunteers want new plugin versions early.

Claude Code lets administrators set plugin update policy at three levels. Per marketplace (plugin catalog), they set `autoUpdate` on a managed `extraKnownMarketplaces` entry. For the whole fleet, `DISABLE_AUTOUPDATER` in the managed `env` block turns plugin auto-update off for every marketplace. It also stops Claude Code's own updates, and it doesn't cover plugins with a `command` source. Per user group, release channels give each group its own marketplace, pointing at a different ref of the same plugins.

Plugin auto-update runs in the background after startup, for marketplaces that have it turned on.